A technical writer named Tomasz has been asked to outline a full-stack app specification and wonders which headings an agent-readable plan should have. The file `prompts/BUILD_PLAN_TEMPLATE.md` in the archived repository anthropics/riv2025-long-horizon-coding-agent-demo offers one layout. It is an XML-style document wrapped in a single `<project_specification>` element, and each child element holds a comment explaining what to write. Its parts include these:

```xml
<project_specification>
  <project_name></project_name>
  <overview></overview>
  <technology_stack>
    <frontend_application></frontend_application>
    <data_layer></data_layer>
    <build_output></build_output>
  </technology_stack>
  <infrastructure>
    <cdk_stack></cdk_stack>
    <cdk_testing></cdk_testing>
    <database_design></database_design>
  </infrastructure>
  <api_contract></api_contract>
  <core_data_entities></core_data_entities>
  <pages_and_interfaces></pages_and_interfaces>
  <core_functionality></core_functionality>
  <aesthetic_guidelines></aesthetic_guidelines>
  <final_integration_test></final_integration_test>
</project_specification>
```

Two of these are groups. `technology_stack` holds the frontend choices, the data layer and how each layer builds, while `infrastructure` holds the AWS resources, their tests and the database design. Claude reads the template when helping users create a project's `BUILD_PLAN.md`.